**Questions and answers: Zoom Meeting SDK on Windows containers and silent recordings**

These answers come from the Windows Meeting SDK reference bundled with the Zoom plugin, a partner-built Claude plugin in the `anthropics/knowledge-work-plugins` GitHub repository.

*Which base image does the template Dockerfile use?*
It uses Windows Server Core, specified as `mcr.microsoft.com/windows/servercore:ltsc2022`.

*What gets installed before the app is copied in?*
The Visual C++ Redistributable. The template downloads `vc_redist.x64.exe` from `https://aka.ms/vs/17/release/` and runs it with three flags:

```dockerfile
ADD https://aka.ms/vs/17/release/vc_redist.x64.exe C:\vcredist.exe
RUN C:\vcredist.exe /install /quiet /norestart
```

*Where do the application files go?*
Three items are copied into `C:\app`: the `SDK` folder, the Release build of the executable (`x64\Release\YourApp.exe` in the template) and `config.json`.

*What kind of Docker host is needed?*
A Windows-based one, because Windows containers require it.

*Can an app with a graphical interface run in the container?*
Yes. GUI applications are supported, although their UI will not be displayed.

*The app produced an audio file, but it has no sound. What is wrong?*
The reference attributes a silent audio file to wrong audio format parameters. Two calls on the audio data show what the format is: `data->GetSampleRate()` for the sample rate in Hz and `data->GetChannelNum()` for the channel count. The playback command has to agree with them. The example given is:

```cmd
ffplay -f s16le -ar 32000 -ac 1 audio.pcm
```